**Someone without push access can still influence Claude's pushes**

On Azure DevOps and Bitbucket, a required or default reviewer doesn't need push access for Claude to act on what they write. A comment can result in commands being run and commits being pushed, and the filter on who wrote a comment shouldn't be treated as a security boundary. Before you add a reviewer, or a bot with a command such as `/steward +my-lint-bot`, make sure that you trust them. This concerns the watch in Claude Code, the continuing pull request work that `/ship` and `/steward` start.